The Anthropic SDK for Java (GitHub repository anthropics/anthropic-sdk-java) consists mostly of generated code. Contributors can still modify that code by hand, and their modifications are persisted between generations. The repository's CONTRIBUTING.md attaches a warning to this: such edits may result in merge conflicts between the manual patches and the changes that come from the generator.